**Q: Am I reading this right that contact search and contact match each appear twice in Zoom Smart Embed's message names, once as an event and once as a command?**

Yes, that reading is correct. In the Smart Embed Event Contract, a reference file in the phone skill of the partner-built Zoom plugin for Claude, each of the two appears in both lists.

Contact search has `zp-contact-search-event` among the core emitted event types and `zp-contact-search-response` among the core initialization and command messages. Contact match follows the same pattern, with `zp-contact-match-event` as the emitted event and `zp-contact-match-response` as the command message. The suffix tells the two apart: `-event` marks the emitted type, and `-response` marks the message grouped with the commands.